**Threat model entry: repository name reuse in Claude Tag Bundles**

**System.** A scheduled job resends a saved write access list through Update Bundle Repositories in the Claude Tag API (beta, Claude Enterprise organizations only).

**Threat.** The saved list identifies repositories by name, and names change on GitHub. The API refuses a former name, but it makes exceptions once something else has taken that name. An accepted former name can give Claude access to a repository nobody intended.

**Example.** The Bundle holds `acme/api`. That repository becomes `acme/api-v1`, and an unrelated one is named `acme/api`.

- Resending `["acme/api"]` fails with `repository_renamed`, mapping `acme/api` to `acme/api-v1`.
- Sending `["acme/api-v1"]` changes nothing.
- Sending `["acme/api", "acme/api-v1"]` gives write access to both.

**Factor: the stored name.** A Bundle remembers each repository's name as of the last change to the list holding it, and this stored name influences whether a former name is accepted. For instance, if the list changed after the rename, the Bundle stores the new name, and the API accepts the former one when you're allowed to add it. Some requests leave stored names untouched:

- a request that changes nothing
- a request that only removes entries, if the organization stores data outside the US
- a request that only removes entries, if the organization uses, might use, or couldn't be checked for a customer-managed encryption key (CMEK)

**Mitigation.** Before each update, compare the saved list with a current read and replace any former names.

**Intended handover.** When the goal is to grant only the repository that took the name, use two requests: both entries first, then `["acme/api"]` alone.